**Drugs and devices compared: safety rules in Anthropic's clinical trial protocol skill**

The clinical trial protocol skill in Anthropic's life-sciences repository drafts protocols for drugs and for medical devices, and several of its adverse event (AE) rules differ between them.

**End of AE collection.** Drug studies stop 30 days after the last dose, though long-acting agents or biologics may extend that. Device studies may run to 90 days, 6 months or the final visit, depending on device type and the potential for late effects. Serious adverse events (SAEs) related to the intervention are collected beyond 30 days, and a potentially related late event that a participant reports to the site is logged as an AE.

**Events of special interest.** For drugs and biologics, the skill names infusion reactions (hypersensitivity, cytokine release syndrome), immune-related AEs for immunotherapy (pneumonitis, colitis, hepatitis, endocrinopathies, dermatitis, neuropathies), cardiotoxicity, nephrotoxicity, hepatotoxicity, neurotoxicity, hypersensitivity reactions such as anaphylaxis, and tumor lysis syndrome in oncology. For devices, it names malfunction, migration or displacement, fracture or breakage, device-related infection, need for removal or revision, and device-related thrombosis or embolism. All go to the sponsor within 24 hours and follow protocol-specific management algorithms. Device malfunctions go immediately to sponsor and manufacturer, and the device may need returning for analysis.

**FDA reports.** The sponsor submits IND Safety Reports for drugs (21 CFR 312.32) or IDE reports for devices (21 CFR 812.150). The skill lists 7 calendar days (initial) and 15 days (follow-up) for fatal or life-threatening unexpected related SAEs, 15 calendar days for other unexpected related SAEs, and an SAE summary in the IND/IDE annual report. Serious, unexpected, related events (SUSARs) get expedited reporting, with all sites' investigators notified.